**Accepted, but at the price of one full cache miss**

A Claude Messages API request can pass validation and still lose its cached prefix once. That happens when no entry in `tools` is offered from the start and the first tool is then defined by value in a system message. Such a request is accepted only if it sends the `inline-tools-2026-09-15` beta header and `messages` includes a `tool_addition` block, and it returns a 400 error otherwise. The underlying cause is `defer_loading: true` on every declared tool. Leaving one tool non-deferred avoids both the error and the miss.